# Tracing the attempt counter through a flaky session

Retry logic around a streaming TypeScript tool runner (`client.beta.messages.toolRunner` in `@anthropic-ai/sdk`, with `stream: true`) limits consecutive failures, not total ones. This skeleton keeps the retry logic and one stop check:

```typescript
class TruncatedToolInput extends Error {}

for (let attempt = 0; ; attempt++) {
  try {
    for await (const messageStream of runner) {
      for await (const event of messageStream) {
        // print deltas
      }
      const message = await messageStream.finalMessage();
      attempt = 0;
      if ((message.stop_reason as string) === "schema_enforcement_failed") {
        throw new TruncatedToolInput("output never matched the schema");
      }
    }
    break;
  } catch (err) {
    if (err instanceof Anthropic.APIError || err instanceof TruncatedToolInput || attempt >= 2) {
      throw err;
    }
    runner = client.beta.messages.toolRunner({ ...runner.params });
  }
}
```

Here `runner` was declared with `let`. A session might unfold like this:

1. The first turn requests a tool and completes, so `attempt` is 0.
2. The connection drops during the second turn. That error is not an `Anthropic.APIError`, so the handler continues. The spent runner cannot be iterated a second time, and a replacement is built from `runner.params`. Those params include the first turn and omit the failed one, which was never appended, so the finished tool call does not run again. The counter becomes 1.
3. The re-issued turn completes and the counter returns to 0.
4. A later turn produces tool-input JSON that the SDK cannot parse. This is the other retryable, non-`APIError` failure, and the counter becomes 1.
5. The retry fails the same way, and the counter becomes 2.
6. A third failure in a row meets `attempt >= 2` and the error is rethrown.

Two kinds of error skip the counter. An `Anthropic.APIError` is rethrown at once. So is the deliberate `TruncatedToolInput`, raised here when `stop_reason` is `schema_enforcement_failed`, which means the output never matched the schema and the loop should stop.